A second-grade teacher usually closes math with a medium-difficulty question. Her new plan from Claude ends on a story problem whose starting amount is unknown, and she wonders whether that is a mistake.

It follows the math guidance of the `k12-lesson-plan-creation` skill in Anthropic's k12-teacher-skills repository. Before writing practice problems, the skill has Claude enumerate the standard's structural cases, from the baseline case every student must clear to the structurally hardest case, the one students most often get wrong. The exit ticket, which is the last phase in the Lesson Sequence, must be that hardest enumerated case and "never a mid-difficulty stand-in". For K–2, that means start-unknown or change-unknown. The case is named in `shared.exit_ticket.teacher`, the teacher-facing part of the exit ticket entry in `lesson.json`.